**Auditing IAM policies before relying on a single Console role (Claude Platform on AWS)**

To be sure that a contractor can sign in to the Claude Console only as Developer, review every IAM statement that applies to the principal. One statement that allows `aws-external-anthropic:AssumeConsole` without the right condition, including a broad `aws-external-anthropic:*` allow, gives the choice of both Admin and Developer. On Claude Platform on AWS, the restriction holds when the permission is allowed only under a condition, with value `developer` or `admin`, on `aws-external-anthropic:Capability`.